**Design note: a report generator on Claude Models on Google Cloud (Google managed)**

The service writes long reports with the Go SDK. It uses prompt caching and enables Resumable Messages, a beta feature (header `resumption-2026-10-08`) in which a paused response returns a resumption token and a follow-up request sends that token to continue the same turn.

**Output limit.** A resuming request is generally allowed to change `max_tokens`, and the first draft raised the limit on each resume. We dropped that plan. On the Google-managed platform, the rule for prompt caching is to order every request body so that `messages` precedes `resumption` and every other top-level field that changes within the turn. For the Go SDK, along with the Python, Java and PHP SDKs, a different rule replaces the ordering: the limit stays the same for the whole turn. The service therefore picks `MaxTokens` once per report and reuses it. A Java port would do the same with `.maxTokens()`, a PHP port with `maxTokens`, and a Python port with `max_tokens`.

**Workers.** Every worker that might resume a report runs against the Google Cloud project that started it. A token's scope is normally the organization and workspace, and on this platform the project takes the place of those two.

**Overnight runs.** Google Cloud batch prediction jobs were considered and rejected for resumable reports. Requests in those jobs neither receive a resumption token nor can submit one.

**Threads.** The design makes no use of message threads, because they are unavailable on the Google-managed platform regardless of whether Resumable Messages is enabled.